Halfway through fixing a translation agency's glossary assistant on Kubernetes, Tomás saved a fresh access token beside the old one and jotted down the old one's name. The fix is deployed, and he is unsure which stored object to remove.

His Helm install runs a Claude Enterprise MCP tunnel, and the token is its connect token. While correcting the tunnel's domain or ID, he recorded the old Secret's name from `tunnel.connectTokenSecret` and created a new Secret named `tunnel-connect-` plus a timestamp. In the cleanup stage, he deletes the old Secret by that recorded name. The `mcp-tunnel` Secret is kept, because it is the one holding the stored `tunnel-domain` value. An install with another install name uses that name in place of `mcp-tunnel`.

Had he not stored a new connect token, this deletion would not apply. Research preview tunnels need release 3.0.0 or later.